"Turning conversation into knowledge: how Slack builds human-agent teams," published by Anthropic, advises leaders to be ready to use their own judgment when they measure the value of AI. According to the article, there is no clean way to prove that how people use AI tools leads to better business results. Jaime DeLanghe, Slack's Chief Product Officer, said that connecting the two still takes "a lot of leaps of faith." The article adds that no dashboard or usage stat will supply that proof.